**Turning everything to the top for a language tutor**

A developer building a Spanish practice app assumed that the strongest setting would give the best tutor, so he ran Claude Sonnet 5.5 at `max` effort. Replies grew long. He then tried to skip the reasoning before each answer by sending this:

```text
thinking: {"type": "between_tools"}
```

The Claude API returned a 400 error. `between_tools` is the thinking setting that runs Claude Sonnet 5.5 without up-front thinking, and it is not accepted at `xhigh` or `max` effort. At those two levels, up-front thinking cannot be switched off.

Effort controls how much the model thinks, and at `xhigh` and `max` both thinking and replies become much longer. Those levels should be kept for work where a quality gain has been measured. Having measured none, he should drop to `high` or below, where `between_tools` is accepted.